**Reading a session `budget`: amount, units and currency**

`budget`, an optional field when creating a session in Claude Managed Agents (beta), puts a hard dollar ceiling on the session's list-priced spend. The limit sits in `max_list_cost`. Its `amount` is a string containing an integer, counted in minor units, meaning cents: `"2500"` is $25.00 and `"500"` is $5. The `currency` must be `USD`, the only one supported. This request caps a session at $5:

```json
{
  "agent": "agent_abc123",
  "environment_id": "env_abc123",
  "budget": {
    "type": "limit",
    "max_list_cost": { "amount": "500", "currency": "USD" }
  }
}
```